A study coordinator at a university hospital has drafted twenty pages on how each of her trial's sites will find and keep volunteers, and she wonders whether all of it belongs in the protocol itself. The NIH/FDA clinical trial protocol template answers this. It is bundled with the Clinical Trial Protocol skill, a Claude Code skill in Anthropic's anthropics/healthcare GitHub repository. Its Section 5.5, "Strategies for Recruitment and Retention," asks writers to identify general strategies for participant recruitment and retention. The fine detail can live elsewhere: Section 5.5 may refer to a separate detailed recruitment and retention plan in the manual of procedures (MOP), and site-specific plans could be included in a site-specific standard operating procedure (SOP). She can therefore summarize the overall approach in Section 5.5, point to the MOP for the full plan, and place each site's own plan in its SOP.